`CreateStreaming`, found on `client.Messages` in the Anthropic C# SDK, returns a Claude API response as a stream of chunks. It takes a `MessageCreateParams` object and is consumed with `await foreach`, so the loop body runs on every chunk the moment that chunk comes in, with no wait for the complete reply:

```csharp
await foreach (var message in client.Messages.CreateStreaming(parameters))
{
    Console.WriteLine(message);
}
```